Months ago Dmitri, a game developer, stopped Claude Code from summarizing his conversations on its own because he wanted control over the timing. Now his long debugging sessions keep ending in `Context limit reached`, the interactive form of the `Prompt is too long` error, which appears when the conversation plus attached files exceeds the model's context window.

What he disabled is auto-compact. It is on by default and normally prevents this error. He has two workable choices. The first is to turn it back on, in whichever place he turned it off: the **Auto-compact** toggle in `/config`, or `DISABLE_AUTO_COMPACT`. The second is to keep it off and run `/compact` himself, which summarizes earlier turns and frees space. With the manual route, he has to run the command before the window fills.